Flashcards in a Java study app are cut from saved Claude conversations, and the cutter first asks each message body whether it holds a list of blocks. On upgrading to v3 of the Claude API's Java SDK, which uses API version `2026-10-21`, the developer sees `isBlockParams()` and `asBlockParams()` no longer resolve.

These methods were renamed on the message content class, itself now called `MessageContentParam`. Wherever a v2 name had `BlockParams`, the v3 name has `ContentBlockParams`. Five v2 methods are affected: `ofBlockParams`, `blockParams()`, `isBlockParams()`, `asBlockParams()`, and the visitor's `visitBlockParams`. The app's check therefore becomes `isContentBlockParams()`, followed by `asContentBlockParams()`, and a visitor implements `visitContentBlockParams`.

In v2 beta code, these names contained `BetaContentBlockParams`. That part also turns into `ContentBlockParams` in v3, so beta and non-beta content classes use matching method names.